During a repair, the maintainer of a theater's seat-booking assistant asked an administrator for two installation tokens, used one, and left the other in her notes. The assistant runs on Kubernetes and works again.

Those are setup tokens for a Claude Enterprise MCP tunnel, the tokens given to the setup component. After a tunnel domain or ID is corrected, each setup token obtained for the correct tunnel is revoked unless it already has been, so both of hers need checking. An Owner (Owner or Primary Owner) opens the tunnel's page from **Organization settings > Tunnels** in claude.ai and revokes them under **Setup tokens**. This step is always done, even when no other tunnel was involved.

Because her install uses Helm, she also deletes any `tunnel-setup` Secret and leaves the `mcp-tunnel` Secret in place. A research preview tunnel needs release 3.0.0 or later for these steps.